A successful `tool_result` in Python is a dictionary with three keys. `type` is `"tool_result"`. `tool_use_id` is `block.id`, where `block` is the `tool_use` block (Claude's request for a tool) being answered. `content` holds the tool's output serialized with `json.dumps`. The developer's code sends this dictionary to the Claude API after the tool has run without raising an error:

```python
{
    "type": "tool_result",
    "tool_use_id": block.id,
    "content": json.dumps(result),
}
```

A failed call is marked by the `is_error` flag, which this success form does not carry.